**We pay Anthropic by invoice, not prepaid credits. I've heard there's a way to contribute our Claude Code sessions to help improve Claude. How do we find out whether we can join?**

You're describing the Development Partner Program, an optional program in which eligible organizations voluntarily share their Claude Code sessions so that Anthropic can improve its services, including model training. For organizations on invoice billing, the route is to contact your Anthropic account executive, who can tell you whether you're eligible.

One condition is known in advance: accounts on Anthropic's zero data retention agreement aren't eligible for the program. If that applies to your organization, it won't be able to join.